# The four places an Owner can allow Claude Science code to run

On Team and Enterprise plans, an Owner decides where members' Claude Science code may run, in **Organization settings > Claude Science**. The controls show up only after Claude Science has been set up, and not every organization has them yet. Organizations with HIPAA compliance enabled follow separate steps.

**Cloud** covers Anthropic's cloud and starts On. It needs **Chat and Cowork unified** on. Switching **Cloud** off confines Claude Science's tools to the other places you allow, yet Claude can still run commands in the cloud. That ability belongs to a different setting, **Cloud code execution and file creation**, in **Organization settings > Capabilities**. Leave it on, since Claude Science can't run analyses or skills in chats without it.

**Members' computers** lets code run in a virtual machine on a member's own computer. Team plans have it On by default, and Enterprise organizations choose during set-up.

**Remote Control** starts Off. Turned on, it lets members connect a server or cluster with remote control. Combined with **Members' computers**, it also lets them run code directly on their own computer where supported, with less protection for their files. A change here changes it in Claude Code too. While it is off, members may see **Request access** at claude.ai/science, and Owners review those requests on the **Requests** tab in **Organization settings**.

**SSH** starts On and lets members connect a server or cluster over SSH, where shell commands have no sandbox. It also applies to the standalone app.

Under **Remote compute**, you may allow **SSH** while **Remote Control** stays off. Keeping Claude Science away from servers and clusters takes both being off, and blocking SSH requires Claude desktop app version 18.57950.2 or later.